User profiles, as Claude Platform OAuth (beta) defines them, are records kept in your own Claude organization, your company's account with Anthropic. Each record stands for one of your customers. A customer's connection, the record of their link to your app, ties their Claude organization to one of these profiles. You work with profiles through the Claude API at `https://api.anthropic.com`.